# The Claude Customer Support Agent: An Overview

Anthropic's GitHub repository anthropics/claude-quickstarts collects starter projects for building on the Claude API. One of them, in the `customer-support-agent` directory, is the Claude Customer Support Agent: a fully customizable chat interface for customer support. Claude powers the conversation, and Amazon Bedrock Knowledge Bases supply the knowledge that the app retrieves.

This pairing is Retrieval-Augmented Generation (RAG), in which an application fetches relevant material from a document store to serve as context for the model's reply. In this quickstart, Amazon Bedrock handles the retrieval. Three things must exist before it works: an AWS account with Bedrock access, a Bedrock knowledge base created in the AWS region the developer wants, and documents or sources indexed in that knowledge base.

The project's README names six key features. The first two are the core of the design: chat using Anthropic's Claude model, and Bedrock integration for contextual knowledge retrieval. Two more make the agent's work visible, namely a real-time display of thinking and debug information and a visualization of knowledge base sources. The fifth is user mood detection, with redirection to an agent where appropriate. The sixth is a highly customizable user interface built from shadcn/ui components.

On the technical side, the app uses the Anthropic TypeScript SDK, published as `@anthropic-ai/sdk`, at version 1.x. Installing its dependencies requires Node.js 20 or later.